To trim costs, a tech-support chat product opens each session on a strong Claude model and hands the thread to a cheaper one after a few turns. The savings are smaller than planned.

Switching models inside a conversation has two costs on the Claude API. It cold-starts the prompt cache, the stored prefix of the conversation that makes repeated input cheaper. And where the new model cannot read the old model's thinking blocks, which hold its earlier reasoning, the conversation runs on without that reasoning.

Switch between conversations: choose the model when a support session starts and keep it to the end. Any design that routes a single conversation between models inherits the same costs, so a per-turn router has to count them too. To spend less on routine turns, per-message effort, where it is accepted, lowers effort while keeping the cached prefix.